`CMA_SERVER__ADDR`, like any environment variable of a self-hosted Claude Managed Agents server, outranks the matching key in the YAML settings file, and the file outranks the default (`127.0.0.1:8400` for `server.addr`). At startup, the log names the origin of every setting that you set and of most defaults, and prints `***` for secrets:

```
server.addr=0.0.0.0:8400 (file)
```

On Docker Compose, set a variable for a setting that belongs in the file only when the documentation tells you to. If the file depends on that setting, `docker compose up` can fail and leave the server down.